**I flipped on the egress gateway in self-hosted Claude Managed Agents. Which key, certificate, and address values am I supposed to supply, and what is each one for?**

Three settings are required alongside `egress.gateway_enabled: true`, and none has a default:

- `egress.gateway_key_file`: the path of a file with the key that the gateway presents to the server.
- `egress.ca_cert_file`: the path of the PEM certificate of the gateway's certificate authority.
- `egress.gateway_proxy_address`: the `host:port` where sandboxes reach the gateway's proxy port.

```yaml
egress:
  gateway_enabled: true
  gateway_key_file: /etc/cma/gateway.key
  ca_cert_file: /etc/cma/gateway-ca.pem
  gateway_proxy_address: gateway.example.com:3128
```

The paths, host, and port shown are placeholders for your own values.